**Claude asks before starting one more simulated phone**

On his 16 GB laptop, Diego, a student, has two Claude conversations busy on two simulators. A third does other work, then asks whether to start another device.

Claude Code Desktop has a limit of about one running iOS simulator per 8 GB of Mac memory, with a simulator that has some iOS services off counting as half. When other sessions occupy every running simulator and that limit is reached, Claude boots a shut-down simulator that Diego named, or one whose device model or iOS version the task needs. Otherwise, if none comes free while Claude does other work, it asks first. Asking requires Claude Desktop v18.35363.0 or later.

The iOS Simulator pane is a macOS public beta on Pro, Max, Ultra, Team, and Enterprise plans, unavailable to HIPAA-configured Enterprise organizations or through third-party providers.